# Timeline: How Replay Theater Went from Idea to Working Mod

Replay Theater is a Claude Code mod in the anthropics/claude-code-playground repository that replays the file edits of Claude's last turn. Its README describes these stages.

**The pitch.** Claude wrote ten ideas for mods, and Replay Theater was one of them, under the tagline "Scrub through what Claude just did." The idea described a timeline of edits drawn with `ui.render` on `Pane`, with `Button` elements, and recorded from the `tool.call` hook. A developer would install it to review a long run in a minute.

**The build prompt.** One short prompt chose this idea and two others by number:

> implement 1,2,7. give me zips for them. test them in claude code and get me screenshots of what they look like when used.

**The build.** The mod was built with Claude in Claude Code. The finished mod does not call a model itself.

**A design change.** In the pitch, the pane opened on its own after each turn. The built version instead shows a one-line hint above the prompt and opens the pane only when asked, through `/replay` or the Replay button.

**Testing.** The test runs and screenshots used Claude Sonnet 5. A rename across three files produced 5 edits, and the pane stepped through all of them with Prev, Next and Close. A Write of a new file appeared as one step.

**Versions.** Building and testing took place on Claude Code 2.1.280, and `claude plugin validate` passes on 2.1.285. The stated requirement is 2.1.287 or later, where mods load by default, plus a terminal. The pane sits inline above the prompt or docks right in the fullscreen layout, and no environment variables or configuration are needed.